# Worked example: a managed policy that requires Bash sandboxing in Claude Code

An administrator wants the operating system to restrict where Claude's shell commands can write and which servers and websites they can reach, on every developer computer. The feature for this is Claude Code's Bash sandboxing, required through managed settings. This `managed-settings.json` requires sandboxing, fixes the list of allowed hosts, and denies two credential paths and one environment variable. The hosts and credential entries are placeholders to replace.

```json
{
  "sandbox": {
    "enabled": true,
    "failIfUnavailable": true,
    "allowUnsandboxedCommands": false,
    "autoAllowBashIfSandboxed": false,
    "enableWeakerNestedSandbox": false,
    "enableWeakerNetworkIsolation": false,
    "allowAppleEvents": false,
    "allowNestedUserNamespaces": false,
    "allowNewRepositories": false,
    "filesystem": { "disabled": false },
    "network": {
      "allowManagedDomainsOnly": true,
      "allowedDomains": ["git.example.com", "packages.example.com"],
      "allowAllUnixSockets": false,
      "allowLocalBinding": false
    },
    "credentials": {
      "files": [
        { "path": "~/.aws/credentials", "mode": "deny" },
        { "path": "~/.ssh", "mode": "deny" }
      ],
      "envVars": [{ "name": "GITHUB_TOKEN", "mode": "deny" }]
    }
  }
}
```

Because `enabled` comes from managed settings, sandboxing is on even for a developer who set a different value.

The `false` value on `autoAllowBashIfSandboxed` leaves sandboxed commands subject to permission rules and the permission mode. An administrator who prefers fewer prompts can change it to `true`, which turns on auto-allow, where most sandboxed Bash commands are approved without a prompt.

Eight keys in the file control settings that loosen sandboxing, and `false` keeps each one off: `enableWeakerNestedSandbox`, `enableWeakerNetworkIsolation`, `allowAppleEvents`, `allowNestedUserNamespaces`, `allowNewRepositories`, `filesystem.disabled`, `network.allowAllUnixSockets` and `network.allowLocalBinding`.

The administrator deploys the file to one test computer per platform first. Preparation comes before that step, since this policy makes Claude Code exit at startup on native Windows and on Linux or WSL2 computers that lack `bubblewrap` or `socat`. Some tools and commands still run unsandboxed under it, as Bash sandboxing is not a security boundary.